**Earlier nonce Secrets that remain beside a live Sandbox**

An operator may find an earlier nonce Secret still present for a Sandbox that `cma-dispatcher` manages with `-claim-mode direct`. This is expected: Anthropic's dispatcher for CMA sandbox pods holds only `create` on `secrets`, so it has no means of removing the older Secret, which goes away only when the Sandbox is deleted. The event that leaves such a Secret behind is a re-arm following a dispatcher restart.